# A Tunnel's Life as Seen Through `anthropic_beta_tunnels`

The `anthropic_beta_tunnels` data source, part of the public beta Anthropic Terraform provider (`anthropics/anthropic`), reports each tunnel as an entry in its `items` list. Following one tunnel through time shows what its attributes hold at each stage.

**At creation.** The moment the tunnel was created appears in `created_at`, written as an RFC 3339 datetime string. The tunnel has an `id` that starts with `tnl_` and identifies it uniquely. It also has a `domain`, a hostname assigned by Anthropic that is globally unique.

**While active.** As long as the tunnel has not been archived, `archived_at` is null. Its `display_name` holds a human-readable label of 1-255 characters if one was set, and null if not. A data source block with default settings can return the tunnel at this stage.

**At archiving.** `archived_at` now carries an RFC 3339 datetime string that records when the tunnel was archived. The tunnel also drops out of default listings, since the `include_archived` argument is false unless a configuration says otherwise. To see the archived tunnel again, turn the argument on:

```hcl
data "anthropic_beta_tunnels" "history" {
  include_archived = true
}
```

**After archiving.** The tunnel's `domain` does not return to circulation. Anthropic never reuses a tunnel domain, and archiving does not change that, so no later tunnel will be given the same hostname. A `domain` value seen in an older listing still refers to that one tunnel.